Because the per-task reference files are very large, Claude is instructed not to load several of them together. It reads just the one that matches the task at hand, and it does so as that task begins; for report assembly, for instance, the file is `references/task5-report-assembly.md`. This loading rule is part of initiating-coverage, a skill in Anthropic's financial-services repository that creates equity research initiation reports through five tasks.